**I started a Ralph loop in Claude Code and want out. Does the plugin give me a way to stop it?**

Yes. The Ralph Loop plugin, found at `plugins/ralph-loop` in the GitHub repository anthropics/claude-plugins-official, includes a command for this purpose. It is defined in `commands/cancel-ralph.md`, and its description reads "Cancel active Ralph Loop". Its job is to cancel a Ralph loop that is currently running in Claude Code.

A Ralph loop is the plugin's iterative development cycle: you run `/ralph-loop` once with a task, and a Stop hook blocks Claude's attempts to exit and feeds the same prompt back until the task is complete. The cancel-ralph command is how you end that cycle yourself.